**Briefing: the reference material in the financial-statements skill**

Anthropic's knowledge-work-plugins repository on GitHub contains a finance plugin, designed primarily for Cowork, Anthropic's agentic desktop application, that also works in Claude Code. One of its skills, `financial-statements`, walks through generating an income statement. Supporting material accompanies that workflow: presentation notes for the cash flow statement under ASC 230 / IAS 7, a balance sheet reference format, an indirect-method cash flow reference format, eight common period-end adjustments and six reclassifications.

The choice of an indirect-method template matches the skill's GAAP notes. Those notes call the indirect method the most common approach. It starts with net income and adjusts for non-cash items. The direct method is permitted, the notes say, but it is rarely used, and it requires a supplemental indirect reconciliation.

The template ends by reconciling cash. Once operating, investing and financing activities have been totaled, these lines close the statement:

```
Effect of exchange rate changes on cash

Net Increase (Decrease) in Cash and Cash Equivalents
Cash and cash equivalents, beginning of period
Cash and cash equivalents, end of period
```

Three of those four lines depend on what counts as a cash equivalent. The skill's definition is short-term, highly liquid investments with original maturities of 3 months or less.

The skill states that it assists with financial statement workflows but does not provide financial advice, and that qualified financial professionals should review all statements before they are used in reporting or filings.